An administrator called Devi has given a contractor a workspace ID for the team's Claude setup on AWS. The contractor writes back confused: the address for starting an agent holds only a region and a short path, and he was about to add the ID to the JSON payload.

The ID belongs in a request header. On Claude Platform on AWS, the curl example for Create Session, the beta Claude Managed Agents endpoint POST `/v1/sessions`, identifies the workspace like this:

```bash
-H "anthropic-workspace-id: $ANTHROPIC_AWS_WORKSPACE_ID"
```

Devi tells him to store the ID in the `ANTHROPIC_AWS_WORKSPACE_ID` variable and add that line to the request sent to `https://aws-external-anthropic.$AWS_REGION.api.aws/v1/sessions`. The body in that example keeps only `agent`, `environment_id`, `initial_events` and `title`. The header names the workspace, while authentication comes from the SigV4 signing options and the `x-amz-security-token` header in the same command.